Which kind of call is pending? That question decides how a client backs out of a tool call that a dynamic workflow run's thread left waiting after an interrupt in Claude Managed Agents (beta). If the call is asking for confirmation, the client denies it. If it is a custom tool call that was allowed, say a request to post a report that is no longer wanted, the client still returns a result: the reason goes as text in `content`, and `is_error` is `true`.